**Q: What counts as a "Type A" assumption in the Bio-Research plugin's risk skill?**

In the Risk Assessment and Assumption Analysis skill of Anthropic's Bio-Research plugin, Type A assumptions are assumptions about biological reality. They are facts about the world that either are true or aren't, and they won't change while the project runs. The skill gives five examples: new cell types exist beyond those currently known, a particular gene regulates the process under study, two proteins physically interact, a pathway functions in the organism of interest, and the biological effect size is detectable. The other category, Type B, covers technical capability, which can change during a project as methods improve.